# Decision guide: Claude Code says its browser tools aren't available

Use this guide when Claude reports in a Claude Code CLI session that it has no `mcp__claude-in-chrome__*` tools, which are the browser tools that work through the Claude in Chrome extension. Run `/chrome` in that same session and match the `Status` line:

| `Status` shows | What to do |
|---|---|
| Enabled | Ask Claude again to use the browser tools. If they are still missing, open `/permissions` and delete any deny rule on `mcp__claude-in-chrome`. |
| Not connected | Choose "Reconnect extension" in the `/chrome` menu. |
| Turned off in /mcp | Run `/mcp`, pick `claude-in-chrome`, and select **Enable**. |
| Not enabled in this session | Choose "Reconnect extension", then follow the message displayed under the menu. |

**Reconnecting didn't work?** Treat it as an undetected extension. Confirm in `chrome://extensions` that the extension is installed and enabled, run `claude --version` to see whether Claude Code is current, check that Chrome is running, and select "Reconnect extension" from `/chrome`. Restarting both Claude Code and Chrome comes after that.

**Expected the project to switch Chrome on?** It can't. Claude Code ignores `CLAUDE_CODE_ENABLE_CFC=1` in a project's `.claude/settings.json` or `.claude/settings.local.json` and warns you that it did so. Those files live in the project directory, and a checked-out repository must not be able to link Claude to your browser. Start with `claude --chrome` yourself.

**No `/chrome` command at all?** Check the prerequisites: a Chromium-based browser, extension version 1.0.36 or later, a Pro, Max, Ultra, Team, or Enterprise plan, and a `/login` sign-in. API keys, `claude setup-token` tokens, third-party providers, and WSL aren't supported.